**Who exactly is allowed to redeem the credit token that comes back with a Claude refusal?**

For fallback credit (beta), the answer varies by platform:

| Platform | Token is bound to |
| --- | --- |
| Claude API | The organization and workspace that got the refusal |
| Microsoft Foundry | The organization and workspace, as on the Claude API |
| Amazon Bedrock | Your caller identity |
| Claude Models on Google Cloud (Google managed) | Your caller identity |

The last two platforms have no workspaces, and a token from either one redeems only on the platform that issued it.

The reasons `wrong_organization`, `wrong_workspace` and `wrong_platform` all mean that the token was issued somewhere else. Send the retry from where the refusal came, within the token's 5 minutes.